Measured-search reports, which close a latency search on a Claude API workload where many changes are weighed against each other on an eval, start from the skeleton of the standard latency-optimization report. That skeleton is kept, and two sections are added to it. One is titled "the rules written beforehand" and also carries the approved budget and the amount spent. The other is titled "combinations by configurations", where a configuration is one mix of model, effort and thinking and a combination is a set of changes switched on together.